**One handle for the whole life of a Claude batch in Rust**

Submitting a group of prompts, checking on it, collecting the answers and calling it off are the four jobs in the life of a Claude message batch. The Anthropic Rust SDK puts all of them on one handle, as the methods `create`, `retrieve`, `results` and `cancel`. Because each is async, calls end in `.await?`. That handle to the Message Batches API comes from `client.messages().batches()`:

```rust
let batches = client.messages().batches();
let mut results = batches.results(&batch.id).await?;
```

In the snippet, `batch` is a batch created earlier whose processing has ended.